Eve Legal's AI outcomes team is a dedicated group that guides every new law firm through its first 90 days on Eve, an AI-native platform for plaintiff-side firms that builds on Claude. According to Anthropic's case study on the company, this onboarding automates 80% of the work that the firm previously did manually.